Number ranges, denominator sets, operation types and representational forms can all limit what an item in a formative math check may contain. Under the k12-check-for-understanding skill in anthropics/k12-teacher-skills, Claude must design items within whichever of these limits apply. They come from the learning components, the granular targets within a standard that the Learning Commons Knowledge Graph returns through `find_learning_components_from_standard(caseIdentifierUUID)`.